**Webhooks as a signal that input is needed**

Webhooks give an application a way to learn that a Claude Managed Agents (beta) session has paused for input. After subscribing, the application receives a notification when the pause happens. One such pause occurs when a tool call has the outcome `ask` and waits on your approval. The notification is the cue to respond, and the decision itself is sent as a `user.tool_confirmation` event.